**Updating beta plugin type names and imports (Anthropic Python SDK)**

Beta callers of the plugins API had to adjust type names when plugins became available outside beta in Anthropic Python SDK 2.21.0 on 2026-12-14. An installation setting's target could no longer be the `organization_member` variant. Six sets of errors and details types were also relocated from the beta namespace and renamed without the Beta prefix. They belong to `scan_pending`, `scan_failed`, `unsupported_charset`, `skill_name_taken`, `registration_pending` and `plugin_name_taken`.